At a biotech startup on Claude Enterprise, the research team does demanding analysis while the support team mostly drafts short replies. The administrator has been emailing support staff to ask them to pick a cheaper model by hand, with little effect, since most members never touch the picker.

Claude Enterprise supports per-role model access and effort caps, which makes the emails unnecessary. An effort cap limits the effort level a role can use. A custom role can carry a default model and an effort cap that differ from the organization-wide default. The administrator first chooses the organization-wide default model, then lists the custom roles that need something different and sets a default model and effort cap for each in the organization settings. Support's role can get a mid-range default with capped effort for its routine work, and the research role can be configured separately.